**Fields inside `poll_status`**

`poll_status`, the attribute describing Anthropic's JWKS (JSON Web Key Set) polling for an issuer in the Anthropic Terraform provider's `anthropic_federation_issuers` data source, contains three read-only fields. `consecutive_failures` counts consecutive fetch failures since the last success. `last_fetched_at` tells when the last successful fetch completed. `next_poll_at` tells when the next fetch is scheduled, and it is null if polling is paused.